**Pricing page: coverage and use**

Pricing, at platform.claude.com/docs/en/about-claude/pricing, is where the Claude Platform publishes what tokens cost. Its rates are current, stated per token, and given for every Claude model. Those rates are an input to a model comparison and not its verdict, because Anthropic advises judging models on cost per completed task. A newer model can raise or lower that cost, so an upgrade should be tested before switching.